If an AWS account restricts AWS KMS access by IP address, the restriction has to let Anthropic's outbound IP addresses through before Claude's customer-managed encryption keys (CMEK) feature is set up. The person working in AWS must also be able to do two things: make a new KMS key and set the key policy on it. In AWS terms, those abilities are the permissions `kms:CreateKey` and `kms:PutKeyPolicy`.